**`next` in a Claude Code mod hook**

`next` is the third argument given to each hook (event handler) in a Claude Code mod, after the mods API `$` and the event input `e`. It is a function. Calling it sends the event to the other mods first and afterward to Claude Code's own behavior, and it returns the result. Mods, which are plugins with a JavaScript or TypeScript hooks module, require Claude Code v2.1.287 or later.

```javascript
on('tool.call', async ($, e, next) => {
  // Other mods, then Claude Code, handle the event
  return next(e)
})
```